**Can we have two Primary Owners in Claude?**

*My cofounder and I both want to be Primary Owner of our Claude Team organization. I figure we can just add a second one, and I've heard that seat is free anyway.*

Both assumptions are mistaken. A Claude organization on a Team or Enterprise plan can have only one Primary Owner, so you and your cofounder will have to pick one holder for that role. The seat is also not extra: the Primary Owner occupies one of your plan's licenses, so count it when you work out how many seats you need. The cofounder who isn't Primary Owner could take the Owner role, which can pay invoices and modify roles but cannot provision new seats or request data exports.